**Q: Doesn't the executor model figure out by itself how often to consult Claude's advisor tool? I left my system prompt alone on purpose.**

Not reliably in every domain. The advisor tool (beta, type `advisor_20260301` in the Messages API) lets a faster executor model ask a higher-intelligence advisor model for a plan mid-generation. With nothing in the system prompt steering it, the executor tends to make fewer advisor calls than it should in some domains, and coding is the clearest case. Research tasks typically manage on the tool's built-in description alone. For a coding agent, prepend Anthropic's suggested timing and advice-handling blocks to the executor's system prompt. They target consistent timing and around two to three calls per task. A prompt doesn't guarantee a call, so measure how often your executor actually makes one.